**Getting an MCP server listed in the MCP Registry**

A developer who wants a Model Context Protocol (MCP) server to appear in the MCP Registry has to send the Registry metadata about that server, since the Registry stores metadata and never the package itself. The official CLI for this job is `mcp-publisher`. You can get it through Homebrew or as a pre-built binary from the releases of the `modelcontextprotocol/registry` GitHub repository. While the Registry remains in preview, data resets and breaking changes are possible.